**Timeline of an embedded session in Zoom Meeting SDK Web Component View**

Component View places a Zoom meeting inside a web page and is driven through a `client` object. This timeline arranges calls from the zoom-meeting-sdk-web skill, in the partner-built Zoom plugin of Anthropic's knowledge-work-plugins repository, along the life of one session.

**Setup.** The app calls `await client.init()`. Two of its options, `webEndpoint` and `assetPath`, are filed by the skill under Zoom for Government (ZFG). A team that self-hosts the AV libraries points `assetPath` at their custom path.

**Connection.** Event handlers are registered with `client.on(event, handler)`. The 'connection-change' event reports `payload.state` as 'Connecting', 'Connected', 'Reconnecting' or 'Closed'.

```javascript
client.on('connection-change', (payload) => {
  console.log('Connection:', payload.state);
});
```

**In the meeting.** Changes among participants arrive as 'user-added', 'user-removed' and 'user-updated'. The 'active-speaker' event covers the active speaker, and 'video-active-change' covers video state. The app can also read or change state directly:

```javascript
const currentUser = client.getCurrentUser();
const participants = client.getParticipantsList();

await client.mute(true);
await client.muteAudio(userId, true);
await client.muteVideo(userId, true);
```

The two audio calls and the video call are awaited in the skill's listing, while the two getters are not.

**Exit.** A user departs with `client.leaveMeeting()`. Only the host can call `client.endMeeting()`.

**Unsubscribing.** A listener is removed by passing the event name and the handler function to `client.off`, as in `client.off('connection-change', handler)`.